An infrastructure contractor is setting up a client's bucket for use with the Claude API. He picked the cloud region closest to the client's office, and the API refused the request. He wonders whether the problem is permissions or location.

The answer is in the error code. In the Claude API's beta External Storage endpoints, which live under `/v1/organizations/external_storage` and handle buckets in an organization's own cloud account, `unsupported_region` arrives with HTTP status 400 when `provider_config.region` is not a region where External Storage is available. Its details have the type `BetaUnsupportedRegionErrorDetails` and hold only `error_code: "unsupported_region"`. Since the code points at the region value, the contractor needs `provider_config.region` to name a region where External Storage is offered.